**`capabilities.context_management` in the Claude Models API**

`capabilities.context_management` reports a model's context management support and available strategies in the Claude Models API. A top-level `supported` boolean covers the feature overall. Three further entries cover individual strategies: `clear_thinking_20251015`, `clear_tool_uses_20250919` and `compact_20260112`. Each strategy entry is either an object with its own `supported` boolean or null.

```json
"context_management": {
  "clear_thinking_20251015": { "supported": true },
  "clear_tool_uses_20250919": { "supported": true },
  "compact_20260112": { "supported": true },
  "supported": true
}
```